# Prompt injection in the Slack × Claude Managed Agents bridge

The Slack bridge in Anthropic's `claude-quickstarts` repository (`managed-agents/slack`) starts a Claude Managed Agents session whenever someone @mentions the bot. The prompt is whatever that Slack user typed, so the bridge's setup guide, `skill.md`, treats message text as untrusted input.

The risk comes from what the agent is allowed to do. It has the full toolset, including `bash` and web fetch, it runs in a sandbox with unrestricted egress (outbound network access), and no person approves any step. The file `agents/slack-assistant.md` sets this policy on the toolset:

```
permission_policy: {type: always_allow}
```

The policy is `always_allow` because the bridge has no approval surface. A tool set to `always_ask` would idle the session with `stop_reason: requires_action`, waiting for a confirmation that nobody in Slack can give. The guide says that once you add an approval flow, such as a Slack button that sends `user.tool_confirmation`, you should switch the risky tools back to `always_ask`.

The bridge includes one defence in the prompt itself. `src/agent.ts` wraps the message in `<slack_message>` tags, and the system prompt tells the agent that tagged text is data. According to the guide, this lowers the odds that an injected instruction is followed but does not remove them.

The remaining advice limits what a successful injection can reach:

- Keep secrets out of the sandbox.
- Scope any repo or MCP credentials that you add to what a hostile message should be able to touch.
- Consider switching `environments/slack-assistant.yaml` to `limited` networking with an allowlist.